**Q: We're a small team with no ML engineers. Is it realistic to moderate user posts with Claude instead of training our own classifier or hiring reviewers?**

It's realistic, and cost and speed of implementation are among the main reasons to choose a large language model such as Claude for content moderation. A traditional machine learning system demands significant engineering resources, people with ML expertise, and spending on infrastructure. Paying humans to review content is more expensive still. Claude lets you get a sophisticated moderation system running in significantly less time and at a much lower cost. For a team without ML specialists, a need for cheap and rapid implementation is a good indicator that Claude fits better than a traditional ML or rules-based approach.